**Using a marketplace name in a plugin link doesn't work**

Putting a marketplace's name into a Claude Code plugin install link for VS Code is a mistake, since `vscode://anthropic.claude-code/install-plugin` rejects names in its `marketplace` parameter. The fix is to supply the marketplace's source instead, for example `anthropics/claude-plugins-official` in GitHub `owner/repo` form, `git@github.com:owner/repo.git` as a git SSH address, or an `https://` URL. This is the thing to check when the Claude Code VS Code extension reports `Invalid plugin installation URL`.